`.with_raw_response` is an accessor in the `anthropic` Python SDK, used in calls such as `client.messages.with_raw_response.create(...)`, that returns a response object with headers and a status code. In SDK 0.x it returned `LegacyAPIResponse` on both the sync and the async client. As of 1.x, a sync client returns `APIResponse` and an async client returns `AsyncAPIResponse`. These two classes are the ones that `.with_streaming_response` already used before the upgrade.